A university research computing administrator, Amara, looks after the Claude organization that several labs share. She is drafting a list of what she could keep in code, and her question concerns the organization-level pieces: can the workspaces and service accounts go into version-controlled files too?

They can, with the Anthropic Terraform provider, announced in beta in Anthropic's Claude changelog on Dec 3, 2026. The provider manages Claude Platform resources as code, and one of the two groups it covers is organization resources. Anthropic's examples of these are workspaces, service accounts, and Workload Identity Federation issuers and rules. Amara can install the provider from the Terraform Registry using `source = "anthropics/anthropic"` and bring those resources under the same review, plan, and apply steps as her other infrastructure. The beta label carries a warning: resource types and arguments can change during the beta.